**Q: Got a complete example of the file that lets PR Steward handle Renovate PRs with a cost limit?**

Save this as `.claude/skills/steward/SKILL.md` on the default branch, with the opening `---` on the first line:

```markdown
---
name: steward
description: House rules for PR Steward in this repository
user-invocable: false
disable-model-invocation: true
steward:
  bot_authors: ["bot:renovate"]
  max_usd_per_pr: 10
---
```

`bot_authors` lists `renovate[bot]` for Claude Code's PR Steward, written as `bot:` plus the login without `[bot]`. `max_usd_per_pr` sets the spending limit in dollars for each pull request from a listed bot and accepts a number from 5 to 50. If your file already has front matter, add only the `steward:` block. The repository must be on github.com, with its **Steward** option set to **On** or **On (including drafts)**.